**Design note: monitoring signals for Claude Managed Agents sessions**

Our monitor reads session events and sorts them into alerts, counters and gauges.

**Alerts.** We alert on the two event types that report errors. `session.error` reports an error during processing. `workflow_run.error` reports either an error of a workflow run or a start that the server refused.

**No alert on termination alone.** `session.status_terminated` marks the session as ended and irreversibly unusable, on completion as well as on error. The monitor closes the session's record when it sees this event and does not page anyone for it.

**Counters.** Each `session.status_rescheduled` adds to a retry count, since it means that the session is being scheduled again after a retryable error and is ready for the orchestration system. `session.status_running` marks the session as active, with the agent doing work. We also count `agent.thread_context_compacted`, which records a compaction of the conversation context, and we tally `span.model_request_start` and `span.model_request_end`, the start and completion of model inference.

**Gauges.** `session.usage` gives cumulative usage and tracked list cost as a snapshot. The newest value replaces the previous one, because adding snapshots together would overstate the total.

**Configuration.** `session.updated` includes only changed fields, so we merge it into stored state. A payload with `budget: null` means that the budget was removed.

**Workflow progress.** A run appears at `workflow_run.created`, reports `workflow_run.status_running` or `workflow_run.status_idle`, marks phases with `workflow_run.phase_started` and `workflow_run.phase_ended`, and finishes with `workflow_run.status_ended`, whose `result` we store.